What does the Anthropic C# SDK hand back when the Claude API answers with content that isn't JSON, like a downloaded file? Parsing isn't necessarily appropriate for such a body, so the SDK defines methods that return a binary response, typed as `HttpResponse`. File download works this way: import `Anthropic.Models.Files`, put the file's ID in a `FileDownloadParams`, and pass it to `client.Files.Download`.

```csharp
using Anthropic;
using Anthropic.Models.Files;

AnthropicClient client = new();

FileDownloadParams download = new() { FileID = "file_011CNha8iCJcU1wXNR6q4V8w" };
var binary = await client.Files.Download(download);
```